**How do I add a secret to a Claude Tag Bundle through the API?**

Call the Claude API's Create Bundle Credential endpoint, which is in beta: `POST /v1/organizations/claude_tag/bundles/{bundle_id}/credentials`. Put the Bundle's identifier in the `bundle_id` path parameter. Bundle identifiers begin with `capp_`. A minimal request with Basic authentication looks like this:

```bash
curl https://api.anthropic.com/v1/organizations/claude_tag/bundles/$BUNDLE_ID/credentials \
  -H 'Content-Type: application/json' \
  -H 'anthropic-version: 2026-10-21' \
  -H 'anthropic-beta: experimental-claude-tag-2026-10-21' \
  -H "Authorization: Bearer $ANTHROPIC_API_KEY" \
  -d '{
    "display_name": "Inventory API",
    "allowed_hosts": ["api.example.com"],
    "auth": {"type": "basic", "username": "svc", "password": "secret"}
  }'
```

The call stores the credential on the Bundle named in the path and returns the new credential object without the secret.